**Converting an impact report to PowerPoint with Claude**

PowerPoint conversion is a follow-up step in which Claude turns a completed impact report into presentation materials. The request continues the conversation in which the report was written. An example prompt is: "Convert this report into a 10-slide PowerPoint presentation for our board meeting. Lead with impact, use visuals heavily, keep text minimal. Include the key data points but focus on story and achievement." The prompt fixes the slide count, the occasion and the style of the deck.